**Questions and answers: the reasoning behind ap-processor's rules**

These answers describe the ap-processor skill, which checks vendor bills as part of Anthropic's small-business plugin.

**What counts as an exception?**
The skill lists six kinds of problem: a price above the purchase order (PO), a bill for more than was received, goods received but never billed, goods billed but never received, a duplicate, and an unreadable field.

**Why is a missing PO not on that list?**
Plenty of small businesses never issue POs, so having none is the normal state for many of the bills that the skill sees. Claude is told to note the absence and carry on. The one condition that changes this is an owner who has said that POs are required above a dollar threshold.

**Why do the default tolerances treat quantity more strictly than price?**
The imbalance is intentional. By default any quantity overage is flagged, while a price may drift a little before it draws a flag. The skill explains: "Being billed for more units than arrived is theft or error every time; a small price move is often just a market."

**A vendor's statement lists a charge. Can Claude enter it as a bill?**
No. The skill forbids ever creating a bill from a statement line and reserves statements for spotting gaps. A line on a statement carries no invoice detail, no line items and no tax breakdown, so an entry built from one could not be audited by anyone afterward.